**Design note: what "Restrict organization creation" changes during a OneLogin mismatch**

*Applies to Claude Enterprise plans and Console organizations with OneLogin SCIM provisioning.*

A mismatch occurs when a person authenticates through OneLogin SSO with an email that matches no provisioned Claude account. The outcome depends on one setting, "Restrict organization creation," found in the organization's Identity and access settings.

**Restricted (recommended).** The person gets "Account creation is blocked" and goes no further.

**Not restricted.** The person slips past the organization altogether and creates, or lands on, a free personal account in place of the seat provisioned for them.

The second outcome leaves work behind. Free personal accounts made this way are removed by contacting Anthropic Support. They also belong on the checklist when access stays broken: if SCIM already carries the updated email and a person still cannot log in, check for rogue free organizations and for ghost accounts (seats provisioned under the wrong email), then clear browser cookies and retry. Enabling the restriction prevents further accidental free accounts.

The order of verification matters after the mappings are corrected and a full re-sync has run. The admin reads the OneLogin provisioning activity log first, looking for errors and for the updated email values, and samples a few people to see that the logged format equals the format SSO sends. People are asked to retry only then. An affected person clears cookies for claude.ai and logs in via SSO, and the admin confirms that nobody is creating free accounts.